`/legal-clinic:memo` is the command in Anthropic's legal-clinic plugin (claude-for-legal repository on GitHub) that builds an IRAC memo scaffold: the structure of a case memo and a list of research gaps for the student, with the pedagogy default set to "guide." A companion command, `/legal-clinic:deadlines`, tracks deadlines across the clinic's active docket. It can show, for example, what is due in the next 14, 7, 3 or 1 days, with warnings that follow the clinic's own cadence.